An approval workflow in Zoom Team Chat might post "Expense Report: $500" with Approve and Reject buttons, sent from a bot. Building it requires messages that appear from the bot, rich interactive elements such as buttons, forms, dropdowns and images, and webhooks for handling user interactions. As described in the Zoom Plugin's API Selection Guide, those capabilities come from the Zoom Chatbot API.